**Allowing the connectors that come bundled with a plugin**

A plugin can bundle connectors, and in a Claude Team or Enterprise organization the plugin's availability setting isn't where you decide whether members can add them. Connectors are governed separately, whether or not they ship with a plugin. To choose the ones members can add, go to https://claude.ai/admin-settings/connectors, the page named **Connectors** under **Organization settings**.